Growing balances of unresolved reconciliation differences show up when totals are followed across periods. An item that appears in every period may point to a process issue and should be identified. A rising number of items from one period to the next should be flagged, as should a total above the materiality threshold, and the outstanding total should be set against the prior period's. These four checks make up the trending guidance in the reconciliation skill of Anthropic's finance plugin.